`/pre-meeting` is the skill in Anthropic's Claude for Financial Advisors plugin that builds a prep document for a client review meeting. Its instructions bar Claude from asking the advisor for permission to gather data. Any question put to the advisor before the document is written has to ask for a fact that only the advisor holds. A missing household name or review timeframe is a proper thing to ask about, while a request for leave to pull records from a connected CRM is not.